**Changing a Claude Code setting in one line**

To change a Claude Code setting by typing at the prompt, give the key and its new value to `/config`, joined by an equals sign. To find out which shorthand keys exist, ask for the list first:

```
/config --help
/config thinking=false
```

The one-line syntax, written `/config key=value`, arrived in version 2.1.181 on June 17, 2026, covering interactive mode, `-p` print mode and Remote Control. The key listing followed in version 2.1.183 on June 19, 2026.